Zero data retention (ZDR) and customer-managed encryption keys (CMEK) meet at a rule about which workspaces on Claude Platform can hold a key. A customer's key can be attached only to two kinds of workspace. One kind has **Standard data retention**, which is 30 days. The other kind uses Enterprise Frontier Safeguards (beta).